From the client's side, a disabled key and a deleted key look alike on the Claude Compliance API. Only the disabled one is recoverable through re-enabling; the deleted one is gone, and the integration needs a newly created Compliance Access Key or Admin API key. Finding out which action was taken on the key therefore comes before choosing a fix. The response common to both states is a 401 `authentication_error` reading `API key has been deactivated.`